**Reasons a server tool did not execute**

If a server tool or MCP tool failed to run and the Claude API response ended with `schema_enforcement_failed`, check whether Inference hooks govern the request: in such requests, a strict call that doesn't match can produce that stop in place of the tool run. Separately, any server tool marked strict needs a matching call before it runs, with code execution exempt. Both behaviors belong to strict tool use, the `strict: true` setting on tools.